On Claude Haiku 5.5, the Claude API's `max_tokens` limit covers thinking tokens as well as the text of the answer. A value carried over from Claude Haiku 4.5 is still accepted, so migration produces no error on this parameter. The risk lies with low values: the model can spend the whole allowance on a `thinking` block, and the response then stops before any text appears. Adaptive thinking is on by default on Claude Haiku 5.5, so this can happen even when a request never mentions thinking.